Reading `"187"` as 187 dollars overstates a Claude Managed Agents (beta) session's cost a hundredfold. With `"currency": "USD"`, that value stands for 187 cents, or $1.87, and it arrives as a string rather than a JSON number. The unit is always whole cents. This is the format of `usage.list_cost.amount`, the field that prices everything the session has consumed so far at public list rates.